During a design review, a platform architect named Olek raises a question about his team's agent on Amazon Bedrock. Once a container of memories exists, can the team later edit the setting that says where those memories are kept?

The answer is no. In the beta Memory Stores API of Claude Managed Agents for Amazon Bedrock, the container is a memory store, and the setting is its backend, typed as `BetaManagedAgentsMemoryStoreBackend`. The backend determines where a memory store's memories are kept. Its definition says: "Set on create and never changed."

The backend is therefore fixed by the request that creates the store:

```
POST /anthropic/v1/memory_stores
```

The API also has an update request, `POST /anthropic/v1/memory_stores/{memory_store_id}`, but a store's backend stays as it was at creation. Olek removes the planned "change backend" step from the design.